**Why do the TypeScript samples for Claude wrap printing the reply in a loop with an `if`? Seems like overkill for one answer.**

The loop reflects the shape of the response. With the Anthropic TypeScript SDK, `message.content` is not one string. It holds content blocks, each of which has a `type`, so code walks through them and reads `block.text` only from blocks whose type is `"text"`:

```typescript
const client = new Anthropic();

const message = await client.messages.create({
  max_tokens: 1024,
  messages: [{ role: "user", content: "Write a haiku about rain" }],
  model: "claude-opus-5-6"
});

for (const block of message.content) {
  if (block.type === "text") {
    console.log(block.text);
  }
}
```

The `for...of` visits every block, and the `block.type === "text"` check confirms that you're looking at text before you access it.